Preparing file limits ahead of launch is possible in Inference hooks for Claude Enterprise, because two values of the beta file checks are editable while **Check files** is still off. One is **Largest file size (MB)**. The other is how long your AI security server has for a file verdict, including the time to send the frame: **File verdict timeout (ms)**, which ranges from 1 to 10,000ms and defaults to the maximum. A verdict slower than that is treated as an unreachable server. Enter or **Save changes** stores either value, and **Discard** reverts the edit.